The triage screen for a screenwriting tool already shows the cases that Anthropic has sent, but its developer can't find the actual conversation text anywhere in the data and wonders whether his credential is missing something.

On Claude Platform, a Console Admin API key with access to the beta Safety Cases API receives two scopes automatically:

| Scope | Allows |
| --- | --- |
| `read:compliance_review_cases` | Listing and reading Safety Cases and Safety Notices |
| `write:compliance_review_cases` | Responding to a Safety Case |

His key is behaving normally. Safety Cases and Safety Notices never hold a message's prompt or response, so the read scope can't surface that text. To read a flagged message, the tool gets an access token. The key's own scopes continue to cover the case list and the button that sends the team's response.